**Question from a new security analyst:** A chat turned into a cloud session halfway through, and I can't tell whether files were still being screened. What else falls outside file checks?

**Answer:** Assume they might not have been. File checks (beta, Claude Enterprise) let your AI security server rule on some claude.ai uploads, and cloud sessions, including a chat that continues as one, aren't checked or aren't always checked. The same status applies to:

- the Files API
- Claude Tag
- Claude in Chrome
- files that Claude moves from a linked computer
- files from Slack, Microsoft Teams, Discord or email
- meeting content

This list isn't the whole set of gaps, since any upload type not listed as covered might go unchecked.